**Timeline: one customer's vault across four months**

This timeline follows a research product built on Claude Managed Agents (beta, header `managed-agents-2026-04-01`) with the Python SDK. The customer's vault, her collection of third-party credentials, contains an `mcp_oauth` credential for an MCP server and one other credential.

**Month 1, first session.** The product attaches the vault when it creates the session:

```python
session = client.beta.sessions.create(
    agent=agent.id,
    environment_id=environment.id,
    vault_ids=[vault.id],
)
```

`vault_ids` is a list. Should several listed vaults contain a matching credential, the platform uses the first one that matches.

**Month 2, multiagent sessions.** The product splits work across threads. The same `vault_ids` argument suffices, since vault credentials extend to all threads in the session. Each agent that should authenticate to the MCP server has that server declared in its own definition.

**Month 3, new tokens.** The customer re-authorizes, and the product calls `client.beta.vaults.credentials.update(credential.id, vault_id=vault.id, auth={...})`. The `auth` object holds `"type": "mcp_oauth"`, the fresh `access_token`, an `expires_at` timestamp and `"refresh": {"refresh_token": "..."}`. The same method can change `display_name`, and `injection_location` on environment variable credentials.

**Month 3, a new OAuth client.** The product is issued a different `client_id`. An update cannot apply it, because `client_id`, `token_endpoint`, `mcp_server_url` and `secret_name` are locked after creation. The product archives the credential, receives `vault_credential.archived`, and creates a replacement.

**Month 4, subscription ends.** The product archives the vault. Its webhook endpoint receives `vault.archived` along with a `vault_credential.archived` event for each underlying credential, the same event type that the direct archival produced in month 3.